Effort, the Claude API parameter governing how much thinking, tool calling, and self-verification the model does, is visible to the model, which makes it the right control for saving money. Lower effort usually generates fewer tokens. The `max_tokens` cap on a single response is different: the model cannot see it, so reducing it does not produce more economical writing. Turns that needed more room are discarded and billed anyway.